**Q: Our Claude Enterprise org already shows One-time sign-in codes as off, so we can just leave it alone and it stays off, right?**

No. **One-time sign-in codes**, the setting that lets Claude find sign-in codes in users' connected apps, is off by default on Enterprise plans, but on January 19, 2027 it turns on by default where it's available. Showing as off today doesn't count as a choice to keep it off.

To hold it off past that date:

1. Go to **Organization settings > Capabilities** before January 18.
2. Under **One-time sign-in codes**, click **Keep disabled**, even though the setting already shows as off.